Omar, a QA engineer, published his test-triage instructions through his company's MCP server so colleagues could use them in Claude Code. His original version ran a shell line to gather results, pointed at a config file with an at-sign, and inserted the session's identifier into a report name. None of that works in the served version.

These are features of local skills, and a skill provided by an MCP server can't use them because the server supplies the content. Three body features are unavailable: `!` commands, `@` file references, and substitution of `${CLAUDE_PROJECT_DIR}` and `${CLAUDE_SESSION_ID}`.

Omar can rewrite the MCP skill without them, or keep it as a local skill under the project's `.claude/skills/` directory. Supporting files remain possible, since Claude reads them from the server as MCP resources. MCP skills need Claude Code v2.1.331 or later.